**I'm new to this. Is Wispr Flow in Claude only useful after a meeting is over, or can it help beforehand too?**

It helps beforehand as well. The Wispr Flow integration gives Claude calendar abilities: it can look up your upcoming meetings, resolve calendar invites and help you prepare before you walk in. The Wispr Flow listing in the Claude marketplace groups these under the heading "Stay on top of your calendar." A typical request would be asking Claude which meetings are coming up and then having it help you get ready for one of them.